`/reload-skills` is a Claude Code command that re-sends the full skill list to Claude. Version 2.1.299 improved the command so that it says this itself. The point matters after a conversation has been compacted, because re-sending the list is how to get skills back after compaction, according to the Claude Code changelog.